`--post-session-hook-timeout-sec <n>` sets the time budget that the Claude Code self-hosted runner gives the `post-session` lifecycle hook. The budget applies on every session end, including runner shutdown, and defaults to `60` seconds. The environment variable `SELF_HOSTED_RUNNER_POST_SESSION_HOOK_TIMEOUT_MS` sets the same budget in milliseconds. The runner executes Claude Code cloud sessions on your hosts as part of self-hosted environments, in public beta on Team and Enterprise plans.

```bash
claude self-hosted-runner --environment-secret-file /etc/runner/secret \
  --hooks-dir /etc/runner/hooks --post-session-hook-timeout-sec 120
```